`KillUserProcesses` is a systemd-logind setting that affects Claude Desktop SSH sessions on a Linux remote machine. Claude Code and Desktop's helper process can otherwise keep running after Desktop disconnects. When the setting is `yes` and applies to the user that Desktop logs in as, that user's processes end as the SSH connection closes. To keep tasks running there, exempt the user, for example with the `KillExcludeUsers` setting.